Suppose an application calls Claude through Amazon Bedrock, and its team wants to produce Word, PDF, Excel, or PowerPoint files, run code in a managed sandbox, see quotas and analyze usage, and get help straight from Anthropic. Each need matches something gained by moving to Claude Platform on AWS. Document generation comes from Agent Skills, the sandbox is Anthropic's managed code execution environment, quota visibility and usage analytics live in the Claude Console, and direct Anthropic support is part of the move.